**Why editing a subagent doesn't change what the lead agent calls**

A developer updates a reviewer agent's system prompt, yet the lead agent that delegates to it keeps using the old definition. That is expected in Claude Managed Agents multiagent orchestration, a beta feature. The lead's configuration was captured as a snapshot when it was created or updated, and the references resolved then remain fixed. This behavior is called pinning, and it covers agents listed in `subagents.predefined_agents` as well as those in `workflows.predefined_agents`. Both are settings of the `multiagent_20261001` type, unavailable on Amazon Bedrock.